In an interactive terminal session, Claude Code by default asks for approval of each pending MCP (Model Context Protocol) server that a project defines in `.mcp.json`. That prompt isn't universal: certain other kinds of session connect a project server without asking first. The per-server prompting in the terminal is what you get when the Boolean setting `enableAllProjectMcpServers` is either `false` or left unset.